Different ERPs keep separate stores of invoices and bills, so a TRES user with several connected ERPs is asked to choose one before matching begins. A single connection needs no question: it is used implicitly, with the company and app named to the user. When nothing is connected, matching cannot happen, the user is pointed to https://app.tres.finance/settings/integrations, and the flow stops. These three cases are defined in tres-invoice-bill-matching, a skill of the TRES Finance plugin for Claude Code.